Ten parts make up a proposal drafted for an owner who has no template. The document opens with the Header, then moves through "What you asked for", "What we'll do", "What's not included" and "Assumptions". The second half runs "Investment", "Timeline", "Terms" and "Next step", and the Signature block closes it. This sequence is the fallback structure set out for the proposal-builder skill, part of Anthropic's Small Business plugin in the anthropics/knowledge-work-plugins repository.